**From endpoint verb to scope action in Zoom**

Creating a Zoom Conference Room Connector (CRC) object or a Contact Center address book item calls for a scope whose action is `write`. Changing an existing item calls for `update`, removing it calls for `delete`, and both fetching one item and listing several call for `read`. An example is "List address books", which needs `contact_center:read:list_address_books:admin`. This pairing of endpoint type and action runs through the CRC and address book tables of the Zoom plugin's `granular-scopes.md` reference in Anthropic's knowledge-work-plugins repository.